**Q: Who is the `commercial-legal` plugin meant for, and what's the first thing setup asks?**

Anthropic's `commercial-legal` plugin is for people who review, negotiate and manage commercial contracts: vendor agreements, SaaS MSAs, NDAs and renewals. Its cold-start interview, the first-run setup conversation, shows a short preamble saying so before it asks any interview questions. Anyone working in a different area is pointed to another command:

```
/legal-builder-hub:related-skills-surfacer
```

The preamble then describes a 2-minute and a 15-minute setup and asks "Quick or full?" The skill tells Claude to wait for that pick before showing anything else.